The Claude API's Plugin list for a Claude Enterprise organization covers both organization marketplaces and members' personal marketplaces, and a caller can ask for just one group. The value `user` returns the personal-marketplace Plugins, while the value `organization` returns those in the organization's marketplaces. Either value goes in the `owner_type` query parameter of List Plugins:

```
GET /v1/organizations/plugins?owner_type=organization
```

This endpoint does not serve Claude Platform (Claude Console) organizations or organizations that have HIPAA readiness enabled.